**Getting Covered Model requests to succeed in a Legacy ZDR workspace**

To call a Covered Model such as Claude Opus 5.6 with 30-day retention, a legacy zero data retention (Legacy ZDR) organization changes one workspace in the Claude Console. At `platform.claude.com/data-controls/retention`, pick the workspace in the dropdown and choose 30-day retention. Clicking **Save** brings up a dialog with terms, and nothing turns on until they are accepted. A page reload verifies the choice, after which the workspace's Covered Model requests go through. The option is labeled **Standard data retention**, or **Anthropic managed** in some organizations, including those approved for Enterprise Frontier Safeguards.